# Editing settings for a Docker Compose upgrade to self-hosted Claude Managed Agents 0.20.0

On Docker Compose, server settings for self-hosted Claude Managed Agents live in `compose.config.yaml`. Edit only the copy in the new release's directory, because the old release doesn't start with a setting that it doesn't support.

**Add one setting.** Release 0.20.0 turned dynamic workflows on by default, so switch them off until you know that you'll keep this release:

```yaml
workflows:
  enabled: false
```

With workflows on, an agent of `multiagent` type `multiagent_20261001` can launch a run of as many as 1,000 agents unprompted. After any run, rolling back requires restoring a backup, and later writes are lost. If you leave workflows on, limit what a run spends.

**Hold one back.** `skills.store` keeps skills in a bucket. Once your servers have run with it, 0.18.0 and earlier don't start on your database, so it also waits for your commitment to 0.20.0.

**Leave one alone.** The stack's own database connection string needs no change. Any other string with a password needs `sslmode=verify-full` or `require_auth=scram-sha-256` so that an impostor host can't collect the password. The second requires SCRAM support in the database and in any pooler.

**Look outside the file.**

- With your own authorization service, update its rules and your settings, or the server doesn't start or the rules allow too much.
- Reserve the `developer` role for trusted people if a service trusts session metadata in headers or agent tokens. In 0.20.0, a `developer` can set it to pose as someone else.
- Rename or remove one of any two different skills with the same `name` across an agent and its subagents, or session creation fails.
- Check who can commit to Git repositories that sessions use, because 0.20.0 tells agents to follow skills in `.claude/skills`.